**Q: Am I remembering correctly that Anthropic's Founder's Playbook has you check your evidence every five customer interviews?**

Yes. An exercise in the guide's Idea stage chapter has founders direct Claude Cowork, after every five interviews, to synthesize their notes and produce two lists. One holds the evidence that supports the hypothesis, and the other holds the evidence that challenges it. The founder then compares their lengths. If the supporting list is significantly longer than the challenging one, the next step is to ask Claude whether that asymmetry reflects what is actually in the data or what the founder was hoping to find.